**Code review question. A pull request upgrades our Claude Enterprise MCP tunnel with `helm upgrade --reuse-values` and no values file. Approve or reject?**

Ask for a change. With `--reuse-values`, Helm can keep a route that someone deleted, so the running tunnel may not match what the team intended. The upgrade should pass the complete `values.yaml` with `-f values.yaml`, together with the chart version and digest that you recorded:

```bash
helm upgrade mcp-tunnel \
  oci://us-docker.pkg.dev/anthropic-public-registry/charts/tunnel:<chart-version>@<chart-digest> \
  -n mcp-tunnel \
  -f values.yaml
```

Any edits belong in `values.yaml` before this command runs. If your install uses another install name, that name replaces `mcp-tunnel`. Should the pull request also move to a new release, it has to begin with the upgrade procedure, which verifies and prepares the release first.